A food truck locator tells Claude Sonnet 5.5 the current queue length, a detail that matters for one reply only. The developer's workaround deletes old notes from the history, which invalidates the cache from that point.

A turn-scoped system message in the Messages API fits, since it stops rendering once a later user message arrives. It requires `mid-conversation-system-clear-at-2026-08-21` in the `anthropic-beta` header.

```json
{"role": "system", "clear_at": "next_user_message", "content": "The queue is 12 people long."}
```

The message is text-only. It cannot carry `tool_addition`, `tool_removal`, `output_config` or `cache_control`; tool and effort changes go in a separate `role: "system"` message without `clear_at`. After clearing, it must stay in `messages` byte-for-byte on later requests, with the old queue figure untouched. On models with preserved thinking, dropping or editing it makes later thinking blocks fail the prefix check, and the request can get a 400 error.